A breadth pass, which adds minimal coverage for every uncovered dimension in a single round, has a specific trigger in eval hill-climbing for a Claude-powered app. It fits when categorizing the remaining failures shows about a dozen dimensions, each contributing two or fewer failures, and none of those dimensions has coverage in the artifact being tuned. Both parts matter: the failures are spread thinly across many dimensions, and the artifact has no content for them.